Deciding for yourself when a Claude API response body is read rules out one of the HTTP access options in the Anthropic Python SDK. With `.with_raw_response`, the whole body has been consumed before your next line of code runs, unless the method streams its result (as it does with `stream=True`). Deferred reading comes from `.with_streaming_response`, which waits until you call a reading method such as `.read()` or `.iter_lines()`.